**When did the TypeScript AWS package get an actual client for Claude Platform on AWS? I see a 0.2.0 release. Is that the one?**

No, the client came one release later. The package in question is the AWS SDK package in Anthropic's TypeScript SDK repository (`packages/aws-sdk` in `anthropic-sdk-typescript`). Its version 0.2.0, released on 2026-04-01, listed a single feature: preparing the AWS package. The AWS client for Claude Platform on AWS was added in version 0.3.0, dated 2026-05-11. If you need the release that introduced the client itself, look for 0.3.0, which followed the preparatory 0.2.0 release by a little under six weeks.